**Verified domains in Claude for Government**

A verified domain is what links a person's email address to an agency's tenant in Claude for Government. The product looks at the domain of the address and routes the user to the tenant on that basis. For this reason, members cannot sign in until the tenant has at least one verified domain. Tenant administrators manage domains on the Identity and access page.